**From Okta's HTTP response to an identity token in Python**

Once a Python workload has sent its token request to Okta with `httpx2.post(...)` and stored the result in `response`, two lines remain:

```python
response.raise_for_status()
return response.json()["access_token"]
```

The first checks the HTTP status, and the second extracts the JWT that Okta issued. Despite the field name, Workload Identity Federation for the Claude API treats this value as the identity token and trades it for a different token, the Anthropic access token. These lines close the example provider function, `fetch_okta_token() -> str`.